**Model string for Claude Fable 5.2 in Python? Dots or dashes? Currently on Fable 5.1.**

Dashes. The Claude API ID for Claude Fable 5.2 is `claude-fable-5-2`, and it takes the place of `claude-fable-5-1` wherever your Python code sets the model:

```python
model = "claude-fable-5-1"  # Before
model = "claude-fable-5-2"  # After
```

The same ID works on Claude Platform on AWS, on Google Cloud and in Microsoft Foundry. Amazon Bedrock is the exception: there you call the `bedrock-runtime` endpoint with an inference profile ID such as `global.anthropic.claude-fable-5-2`.

Swapping the string begins the migration but doesn't complete it. Claude Fable 5.2 has breaking changes that involve edited conversation history, switches between models, the computer use tool and the advisor tool, so review those and rerun your evals too.